A junior developer at a utility company must wire up a "get live help" button and needs the order of steps on the customer's side. The zoom-cobrowse-sdk skill in the partner-built Zoom plugin (anthropics/knowledge-work-plugins) gives the Zoom Cobrowse SDK customer flow. The CDN script loads `ZoomCobrowseSDK`, and the page calls `ZoomCobrowseSDK.init(settings, callback)`. It requests a JWT with role_type=1, the customer role, from the company's own server and calls `session.start({ sdkToken })`. The `pincode_updated` event then delivers the 6-digit PIN that the customer gives the agent.

```javascript
session.on("pincode_updated", (payload) => {
  alert(`Share this PIN with agent: ${payload.pincode}`);
});
session.on("agent_joined", () => console.log("Agent joined"));
```

When the agent joins, `agent_joined` fires and real-time synchronization begins. The session ends with `session.end()` or when the agent leaves.